**Am I right that the Claude Code base action uses Bun when it actually runs, and not just as a developer tool?**

Yes. The Claude Code base action in anthropics/claude-code-action uses the Bun runtime for both development and execution, and its CLAUDE.md lists this among the key design patterns. On the development side, the commands all go through Bun, including `bun install`, `bun run typecheck` and `bun test`. The TypeScript setup reflects the same choice: the base action has a strict TypeScript configuration with Bun-specific settings. If you contribute code, `bun run typecheck` is the build and type check command to run.